**Git behaving differently on a company's own runner**

Annika looks after the self-hosted runner where her company's Claude Code sessions execute. She notices that commits made in its lifecycle hooks are unsigned and that a repository's Git LFS hook did not fire on push.

Claude Code 2.1.283 changed how git behaves in the self-hosted runner's lifecycle hooks. That git now skips a repository's Git LFS `pre-push` hook, ignores a system `core.hooksPath` that is writable, and does not sign commits without `--configure-git`. If Annika expects signed commits from these hooks, the `--configure-git` flag is the first thing to check.

The release also changed `GIT_SSL_CAINFO` and `GIT_SSL_NO_VERIFY` under Anthropic-managed git. There, the runner's own git always verifies Anthropic's git route, and warning lines say what applies where.